**The pdfplumber quick start in `pdf-processing`**

The "Quick start" section of `pdf-processing`, Anthropic's example Agent Skill for PDF work, contains a single Python snippet that extracts text with the pdfplumber library:

```python
import pdfplumber
with pdfplumber.open("file.pdf") as pdf:
    text = pdf.pages[0].extract_text()
```

This code sits inline in `SKILL.md`, the Skill's main file. The form-filling guide, the reference for all methods and the examples of common patterns are kept out of that file. They live in `FORMS.md`, `REFERENCE.md` and `EXAMPLES.md`, which `SKILL.md` links to.